At a craft fair, a visitor hands a candle maker a business card and asks to get her emails. Back home, she wants that one person on her list and started on her welcome series.

She uses Kit, an email marketing service for creators, and the Kit MCP from the Claude marketplace connects Claude directly to her Kit account. Three of its tools deal with adding and enrolling individual subscribers:

```
create_subscriber
add_subscriber_to_form
add_subscriber_to_sequence
```

The first creates the subscriber, the second adds a subscriber to a form, and the third enrolls a subscriber in a sequence. For her visitor, `create_subscriber` puts the person in Kit and `add_subscriber_to_sequence` handles the welcome series.